**I've written plenty of prompts. What does one sentence like "Generate a one-day meal plan for an athlete that meets their dietary restrictions" really convey to Claude?**

That single line gives Claude three pieces of information immediately:

- **The action to take:** generate.
- **What to create:** a meal plan.
- **The key constraints:** it covers one day, it is for an athlete, and it meets the athlete's dietary restrictions.

Compare it with the weaker opening "What should this person eat?", which names no action, no deliverable and none of those constraints. Action, output and constraints make a handy checklist when you review the first line of your own prompts to Claude.